**The endpoint used by `scripts/deploy_managed_agent.sh`**

`scripts/deploy_managed_agent.sh` is the Managed Agents deploy script in Anthropic's commerce-agents repository. It reads `ANTHROPIC_API_KEY` and posts to the address in `ANTHROPIC_API_URL`, which defaults to `https://api.anthropic.com`. The variable name differs from the repository's other two runtime paths: the Messages API runtimes and the Agent SDK runtimes read `ANTHROPIC_BASE_URL` instead.

```bash
ANTHROPIC_API_URL=https://llm-gateway.internal.example \
  scripts/deploy_managed_agent.sh shopping-agent/managed-agents/shopping-agent
```